**Q: We route alerts per workspace. Can I count on every Access Transparency event saying which workspace it concerns?**

Not every event does. An `anthropic_access` event on the Compliance API Activity Feed has two fields for the workspace that the accessed content belongs to. `workspace_id` is a string or null. `workspace_uuid` is a UUID-format string that is present when the access was scoped to a workspace and absent otherwise. Your router therefore needs a fallback for events without a workspace.

The owning organization is a sensible fallback, and it also comes in two forms:

```json
"organization_id": "org_0910d9133038914eta7i3vt",
"organization_uuid": "5b236db4-3fb4-4bf3-a560-b5e266038a15"
```

`organization_id` uses the tagged ID format (`org_...`), and `organization_uuid` identifies the same organization in UUID format.